So that a reader sees DeFi positions at once, without clicking, any wallet holding them has its card opened automatically in the HTML report comparing TRES Finance balances with DeBank. The mechanism is the `open` attribute on the collapsible element:

```html
<details open>
```

Auto-expanding these cards is one of the layout rules in the `tres-asset-balance-validation` skill, which ships with the TRES Finance plugin for Claude Code.